A month-end close is underway, and a senior accountant has her balance comparison in hand with one token marked in red. She asks what to do next.

Once its report renders, the tres-asset-balance-validation skill in the TRES Finance plugin for Claude Code suggests two actions that apply. One is to re-run: the report can be rebuilt with fresh data at any time. The other is to drill down. For any Major discrepancy, the red badge for a delta above 10% between TRES and DeBank, the skill suggests inspecting that specific asset across platforms in TRES Finance to identify which chain is out of sync.

For her flagged token, that means looking at its balance on each platform in TRES rather than at a single total.